Next month, an administrator at a consulting firm moves everyone from Claude Desktop on third-party (3P) to Claude Enterprise, and she assumes that the client decks people made with Claude will come along. They won't. The migration to Claude Enterprise leaves out designs, decks, and the design systems that users added on the computer. A design system is a folder of plain files with the colors, type, logos, and rules that Claude follows when it makes designs and slides.

Before the move, she should have users export to files the designs and decks that they need. Each user finds them under **Artifacts** in the sidebar, opens one, and clicks **Export**. Decks export to PowerPoint, PDF, and HTML, and designs to HTML, PDF, and PNG. The originals stay on the computer.